**If I switch `Cross-matter context:` to `on` in the ai-governance-legal plugin, every skill starts loading all my matters automatically, right?**

That isn't what the flag does. The matter-workspace skill in Anthropic's claude-for-legal repository says that when the `Cross-matter context:` flag in the practice-level CLAUDE.md is `on`, a skill may read files across matter folders only when you explicitly ask it to. Its example request is "compare our position on liability caps across the last five vendor matters". Without a request like that, the default is unchanged even with the flag on: only the active matter is loaded, until you ask for a cross-matter view.